**Question from a backend engineer:** Our scanner can be slow. I figured I'd accept the request, let the user carry on, and send a decision later. Is that how file checks work?

**Answer:** No, the upload is held while your server decides. In file checks (a beta Inference hooks feature for Claude Enterprise), Anthropic sends your AI security server a request about the claude.ai upload and the upload waits. Your server returns its verdict within the **File verdict timeout (ms)** that your organization sets, so choose that value with your scanner's speed in mind. When the server doesn't answer, the outcome comes from your **Failure handling** setting rather than from a verdict.